**I've only got an audio recording of an interview, no picture at all. I assume the video-to-text part of Pagespool's plugin won't take it, given the name?**

The name is narrower than what it covers. The `video-to-text` component of Pagespool's Video to Text plugin for Claude is meant for cases when somebody wants the words of a recording as text, and that recording can be a video file or an audio file, either attached or linked. An audio-only interview fits that description. The component gives you one of two kinds of output: a clean transcript with times and speakers, or subtitles in SRT format.